**Lab: a deploy script that keeps a Managed Agents tool definition in sync**

Suppose a repository stores the desired `tools` for a Claude Managed Agents agent, and a deploy script pushes changes. The agent has one custom tool, which the team's own application executes:

```json
{
  "tools": [
    {
      "type": "custom",
      "name": "set_stock_level",
      "description": "Overwrite the stored stock count for one product.",
      "input_schema": {
        "type": "object",
        "properties": {
          "sku": { "type": "string", "description": "Product code" },
          "count": { "type": "integer", "description": "New stock count" }
        },
        "required": ["sku", "count"]
      },
      "permission_policy": { "type": "auto" }
    }
  ]
}
```

**Step 1: locate the policy.** `permission_policy` belongs to the custom tool and sits at the same level as `input_schema`. It accepts `always_allow`, `always_ask` or `auto`, and `always_allow` applies when the field is left out.

**Step 2: review the wording.** Because `auto` relies on the tool's name and description, the description above says that the tool overwrites a stored count. A phrase like "Stock helper" would not say what changes.

**Step 3: decide whether to deploy.** A whole-object comparison between this file and a read of the agent can report differences that aren't real, since the read can include fields and defaults that the script never sent. Compare only the fields that the file sets, and update the agent when one of those differs.

**Step 4: send the complete definition.** Updates replace `tools`. If a later edit drops the `permission_policy` line and the script pushes the result, `set_stock_level` silently reverts to `always_allow`. Have the script send the policy with the tool on every update.